Passing `--cert-duration` to `setup init` or `setup renew-cert` controls how long the server certificate being issued remains valid. Both are subcommands of the setup component for MCP tunnels, a research preview feature of Claude Platform. When the flag is absent, the period is `2160h`, equal to 90 days. The command below spells out that default explicitly under Docker Compose:

```bash
docker compose run --rm setup renew-cert --output=dir:/path --cert-duration=2160h
```